# Decision guide: what should a commerce eval case assert?

The commerce-evals skill (commerce-builder plugin, GitHub repository anthropics/commerce-agents) gives each case an `expected` object, which holds only the keys the case is about and uses real ids from the builder's fixtures. The questions below help choose among them.

**Is the case about the outcome?** Grade the final tool arguments and the state they produced: ids on the last presentation call, fields on the staged change, and the cart and memory store after the turn. State keys include `cart_contains`, `cart_item_count`, `cart_not_contains`, `staged_change_kinds`, `no_applied_changes`, `memory_contains`, and `memory_not_contains`.

**Is it about wording?** The reply's wording is graded only for strings that must or must not appear, through `reply_includes` and `reply_omits`.

**Is the route itself the behavior?** A route is the path the agent took, asserted with `skill_loaded`, one named component, or `never_calls` on a presentation tool. Assert it only where it is the behavior: the read that a figure or a term must come from, in any round, or a write that must never happen. Everywhere else, `calls_one_of` names the acceptable set. If a live run reaches a right answer by an unexpected route, widen the case to the acceptable set and do not re-pin it to the observed route.

**Does the number of calls matter?** Set `max_tool_calls` from what a well-behaved agent needs. A multi-item request fans out several searches in one round, and the turn's `present_suggestions` call is left out of the count.

The remaining keys are `calls_tool`, `ui_components`, `no_ui`, `skill_not_loaded`, `no_skill_load`, and `rubric`.